**My guess is that for an engineer at Zapier, the main benefit of Claude Cowork was simply getting things done faster. Was there more to it than that?**

There was, by Larisa Cavallaro's account. Cavallaro, an AI Automation Engineer at Zapier, told Anthropic in a customer Q&A that speed and scale were the most obvious shift, "But the deeper change is access." She listed what that access meant in practice. She could interact with layered data in ways she couldn't before. She could build clear visual reports in minutes instead of waiting on someone else to produce them. And she could actually make the case for something with evidence. So speed was part of her answer, but she ranked it as the more visible change and access as the deeper one.